Receiving thinking titles from the Claude Messages API depends on a checklist of three items. First, the request streams. Second, its `thinking` object carries `"display": "titles"`. Third, it includes the beta header `thinking-display-titles-2026-12-01`. Since the feature is still in beta, that header belongs on each request that asks for titles. The titles themselves are short status lines stating what Claude is working on during thinking, and they are available on Claude 4 and later models.